The Claude Fable and Claude Mythos models have these prompt caching prices per million tokens (MTok). Fable 5.1, Mythos 5.1, Fable 5 and Mythos 5 all charge $10 for base input, $12.50 for 5-minute cache writes, $20 for 1-hour writes and $50 for output. Cache hits separate them: $0.25 on the 5.1 models and $1 on Fable 5 and Mythos 5. Fable 5.2 and Mythos 5.2 charge $8, $10, $16 and $40, with $0.20 hits. Mythos 5.2, 5.1 and 5 have limited availability.